**Creating a project for recurring vendor reviews**

A project in Claude Cowork can be created from the working folder, which is the folder on the computer that holds a vendor's documents and the company's risk framework. Doing this keeps the framework, the instructions and memory attached. It is suggested for teams that run vendor reviews regularly, since those three things then carry over from one review to the next.